A volunteer translator had watched one account post contemptuous remarks about people of a certain nationality across many threads in anthropics/claude-code-action. She wanted to know whether the project's rules allowed such a person to be removed for good.

They do, at the last of four levels in the Code of Conduct for Anthropic's Claude Code Action. Level 4, Permanent Ban, applies when someone demonstrates a pattern of violation of community standards. The code says such a pattern includes sustained inappropriate behavior, harassment of an individual, or aggression toward or disparagement of classes of individuals. Repeated disparagement of a nationality is the kind of conduct the last item describes, though community leaders determine the consequence. At this level it is "a permanent ban from any sort of public interaction within the community."